**/diligence-issue-extraction and /tabular-review**

`/diligence-issue-extraction` and `/tabular-review` are two skills in the Corporate Legal plugin for Claude Cowork. The first reads VDR (data room) documents, extracts issues according to house categories and materiality thresholds, and produces findings in house memo format. The second produces a table instead: one row per document, one column per data point, and every cell cited to source.